**Details that must outlive a summary**

Consider an agent that makes a design decision early in a long task and still needs it after its conversation has been condensed. Writing the decision to a file under `/memories` preserves it through summarization. Meanwhile, the conversation itself stays compact through automatic server-side summarizing, with no client-side bookkeeping. The combination described here is the Claude API's memory tool used with compaction, a pairing worth considering for long-running agents.